**Our bucket is called `acme-claude-retention`. What do I send, and which path do I list, to test it with Enterprise Frontier Safeguards?**

Send the workspace a few test requests that contain no sensitive data. On Claude Platform, use a credential for that workspace. Then list the `slab/` folder, building the path from the `bucket_name` and `organization_id` that you gave your apply command:

```bash
gcloud storage ls gs://acme-claude-retention/8a3f2c1e-5b7d-4e9a-a1c6-2f4e8d0b7c35/safeguards-data/slab/
```

The pattern is `gs://<bucket_name>/<organization_id>/safeguards-data/slab/`. With Enterprise Frontier Safeguards (EFS, in beta), customer-owned storage keeps a workspace's Sealed Safety Data in your own Cloud Storage bucket, and objects under `slab/` show that this data arrives. They don't show that Transcripts or Safety Cases arrive.